Two months into a new role, an operations director at a medical supply distributor realizes that nobody can tell him what state the company's Salesforce setup is in. He wants a broad health check now, and later a narrower look at who has access to what.

The Cirra AI Salesforce Admin plugin in the Claude marketplace includes a skill for this, sf-audit. It runs a Salesforce org audit across Apex, Flows, LWC, the data model, permissions, and the other domains named in the skill's argument hint.

The skill offers two sizes of scan. A full scan can produce 15 documents, which suits his first, wide review; the listing says "can", so 15 is a possible output rather than a guaranteed count. A scoped scan gives a narrower, domain-limited report, the better match for his follow-up question about permissions.